**My understanding is that a mobile app hosting Zoom Virtual Agent needs its own handling for links that open a new window. Correct?**

Correct. In the Zoom plugin's Virtual Agent 5-Minute Runbook, the native bridge step for Android and iOS includes verifying that a URL policy is implemented. It names two cases that the policy covers: links with `target="_blank"` and calls to `window.open`.

This check is the third item of that step, following the injection of `window.zoomCampaignSdk.native` on readiness and the wiring of the `exitHandler`, `commonHandler` and `support_handoff` callbacks. The runbook is `skills/virtual-agent/RUNBOOK.md` in the partner-built Zoom plugin of Anthropic's GitHub repository anthropics/knowledge-work-plugins.